# How to decide which desktop tools Claude gets, and who approves them

`BetaAbstractComputerToolset20260801` is the beta class for the computer use tool in the Claude Python and TypeScript SDKs. Your driver subclasses it, with a method for each tool it supports out of 17. Partners supply drivers, and claude-quickstarts has a minimal VNC example that isn't production code.

1. **Implement only what the task needs.** An unimplemented tool goes to the API as disabled. An implemented one is on by default.
2. **Know the options.** The constructor accepts `configs`, `confirm`, and `tool_configs` (TypeScript: `toolConfigs`), passed the same way as for the browser toolset class. The browser's URL policy, file policy, and state report don't exist here.
3. **Settle keyboard access.** Implementing `type`, `key`, or `hold_key` makes the constructor raise a configuration error, unless you either supply a `confirm` callable or switch those tools off through `configs`. Overriding `execute` is treated as implementing all three.
4. **Run it.** In the Python code below, `MyDesktop` is your subclass implementing `type` and `key`, `display` is your desktop wrapper, and `ask_user()` is your function that asks a person.

```python
from anthropic import Anthropic

client = Anthropic()
with MyDesktop(
    display,
    confirm=lambda context: ask_user(f'Allow the "{context.member}" tool?'),
) as desktop:
    runner = client.beta.messages.tool_runner(
        model="claude-opus-5-6",
        max_tokens=1024,
        tools=[desktop],
        messages=[{"role": "user", "content": "Type a greeting in the text editor."}],
    )
    for message in runner:
        print(message)
```

The driver opens as a context manager, and the instance itself goes in `tools`. `context.member` is the name of the tool about to run, and the callable returns `True` to run it or `False` to refuse.